**Create, list, get, update, archive: workspace operations in the Admin API (Claude Platform on AWS)**

Create, list, get, update, and archive are the workspace operations of the Admin API on Claude Platform on AWS. They split into two groups by what they act on. Create and list operate on the organization. Get, update, and archive operate on one workspace, whose ID (such as `wrkspc_01AbCdEf23GhIj`) goes in the URL path. None of the five requires the `anthropic-workspace-id` header that inference and resource requests carry.